The algorithmic-art skill in Anthropic's anthropics/skills repository supplies five example algorithmic philosophies, which are aesthetic movements meant to be expressed in p5.js code. Their names are "Organic Turbulence", "Quantum Harmonics", "Recursive Whispers", "Field Dynamics" and "Stochastic Crystallization". Each example pairs a one-line philosophy with a description of its algorithmic expression. A note after the list says that these are condensed and that the actual philosophy should be 4-6 substantial paragraphs.